**Why a preserved thinking test may show low counts**

Your Claude API test might report fewer thinking blocks than turns, and fewer entries than expected in `input_transformations`, the array that the beta header `thinking-binding-controls-2026-08-01` adds to report dropped or invalid thinking. The explanation can be that Claude didn't think on some turns. To keep the test meaningful, use a demanding prompt like "How many positive integers below 500 have exactly 6 positive divisors?" and look for a `thinking` block in the opening response. On a model like `claude-opus-5-6`, omitting thinking on a turn, such as one with an easy prompt, is possible under adaptive thinking.